Priya maintains a small software company's website, which lives in a Git repository with no content management system (CMS) behind it. She wants more people to find the site, both through ordinary search results and through the answers that AI assistants give.

Rampify, a plugin listed in the Claude marketplace, addresses this need. Its listing describes it as a tool for SEO (search engine optimization) and AI search visibility, and names four things it offers: site audits, keyword research, Search Console insights and fix-ready specs for a codebase. The plugin brings a content marketing workflow into Claude and covers Google search as well as AI search. Rampify is aimed especially at sites built in code rather than managed by a CMS, which matches Priya's setup. She can install it with the listing's Add to Claude button.